`tool_choice` is a Claude Messages API parameter that can force a tool call, but forcing a call suppresses the thinking pass when adaptive thinking is on. The Claude Cookbook's decomposed claims agent (August 9, 2026) therefore omits it from its Sonnet decider and puts the requirement in the system prompt. In the Python SDK, with `RULE_CARD` ending in "Take exactly one action via the tools provided.":

```python
r = client.messages.create(
    model=SONNET,
    max_tokens=2048,
    thinking={"type": "adaptive"},
    output_config={"effort": "medium"},
    system=RULE_CARD,
    tools=terminal_tools,
    messages=messages,
)
```

Here `SONNET` is the model constant, `terminal_tools` lists the final actions, and `messages` carries the claim and findings.